Claude for Manufacturing's root-cause-capa skill requires the base rate to be stated alongside any cluster of failures. In its example, eleven of fourteen failures on night shift means nothing if night shift ran eighty percent of the parts. The skill calls this the single most common way a clustering claim turns out to be nothing, and it notes that computing the rate takes one extra division. It also says to report small numbers as small numbers: three failures split two-to-one across shifts is not a pattern.